Opus 5.5, with the model ID `claude-opus-5-5`, is not a Covered Model, the class of Claude models that require 30-day data retention unless an organization qualifies for zero data retention with them. Claude Opus 5.6 is in that class. In the beta advisor tool, where an executor model consults an advisor model for guidance, Claude Opus 5.5 can advise the same executors as Claude Opus 5.6. That makes it the substitute advisor when the requirement for Opus 5.6 can't be met.